Memory files, notes, and instruction files gather cautions as an agent runs over time, and the model may have authored some of them. Before a migration to Claude Fable 5.2, delete each caution whose reason no longer applies, and rewrite absolute rules so they state their scope and their reason. For a system that is already stuck, Anthropic suggests considering a restart with its memory and notes trimmed.